**Reading a `session.status_idle` event**

`session.status_idle` arrives on the event stream of a Claude Managed Agents (beta) session when the agent has stopped and needs input. The event carries a `stop_reason`, and its `type` field has one of three values. With `end_turn`, the agent finished its turn or was interrupted. With `requires_action`, at least one tool call needs an answer from you. With `budget_reached`, the session's tracked list cost reached its budget. Webhook event types are separate from stream event types, and webhooks use the name `session.status_idled` instead.